A single sale can appear twice in a business's data, once as an order in Shopify and again as the matching settlement in Stripe. Counting both would record the same revenue two times. When the two tools are connected together, only one is used for revenue, and the selection is noted. This double-counting check belongs to report-builder, a skill that Anthropic ships in its Small Business plugin.